For months, a wine importer's developer has run a home-made key checker over every tasting sheet that Claude returns, because nobody could say when a reply had drifted from the agreed shape. The app uses structured outputs, the Claude API feature that makes a response follow a JSON schema. A mismatch is rare, but it can happen.

On models later than Claude 5.5, the response itself can flag the mismatch. Its `stop_reason`, the field that says why Claude stopped generating, is then `schema_enforcement_failed`. The developer reads that field before touching the content and parses JSON output only when it is `end_turn`. With any other stop reason, the output might not match the schema.

Amazon Bedrock, message threads, batch results and OpenAI SDK compatibility change what arrives in this case, so the check needs adjusting there.